A few slow tasks can run far longer than the typical one, and a Claude API agent needs limits to keep that worst case short. One approach informs the model, by supplying the elapsed time or a task budget. The other sets caps at two levels. At the loop level, use both a turn cap and a timeout. At the level of a single call, the cap to set is `max_tokens`.